**Q: I went through the observability agent in the Claude Agent SDK cookbook, and now I'd like an agent that fixes what it finds. Is there a recipe for that?**

Yes. Recipe 03 of the foundations sequence in anthropics/claude-cookbooks, "The Site Reliability Agent", makes the step from read-only observation to read-write remediation. The notebook is `03_The_site_reliability_agent.ipynb`, and its companion code is in `site_reliability_agent/`, both inside the `claude_agent_sdk` folder. You build a site reliability engineering (SRE) incident response agent that investigates a production incident, diagnoses the root cause, applies a fix and documents the result, all autonomously. The recipe follows the whole incident lifecycle, starting at detection, passing through remediation and ending with post-mortem documentation.